**`claude-sonnet-5-5` in the Anthropic TypeScript Foundry SDK**

The model `claude-sonnet-5-5` was added to the Anthropic Foundry SDK for TypeScript in version 0.5.0, released on 2026-09-28. The addition was listed as an API feature and was the only feature in that version. The identifier is written in lowercase with hyphens:

```
claude-sonnet-5-5
```

The package that received it is `packages/foundry-sdk` in `anthropics/anthropic-sdk-typescript`.